**Q: I have a labeled single-choice field working in my MCP elicitation form using `oneOf`. To allow several picks, do I just change `type` to `"array"` and keep the rest?**

Changing `type` alone isn't enough, because the options move and the keyword changes. The Model Context Protocol (MCP), version 2026-07-28, defines `TitledMultiSelectEnumSchema` for `elicitation/create` form fields where the user picks several values and each option has a display title:

```typescript
interface TitledMultiSelectEnumSchema {
  type: "array";
  title?: string;
  description?: string;
  minItems?: number;
  maxItems?: number;
  items: { anyOf: { const: string; title: string }[] };
  default?: string[];
}
```

The titled single-select schema lists its `{ const, title }` options in a top-level `oneOf`. The multi-select version puts them in an `anyOf` array inside the required `items` object. Its `title`, `description`, `minItems`, `maxItems` and `default` are optional, and `default` becomes an array of strings.